**Q: Claude Code spread through our engineering teams faster than I could track. We run Clover for some of them, but I honestly couldn't say which developers are covered. Can Clover tell me?**

It can. Clover Security uses the Claude Compliance API, which lets security platforms monitor Claude activity, to give security teams organization-wide visibility into Claude Code usage. It shows who is building with Claude Code, how much of that usage Clover already protects, and where the gaps are. It then extends Clover's security controls to every developer. The Compliance API is available to Claude Enterprise plans and Claude Platform customers, and Claude Code session content (via the CLI and Claude Desktop) is part of the data it provides for Claude Enterprise. In a Claude Enterprise organization, only the Primary Owner can turn the API on.